The technical lead for a chain of hair salons is planning in-person payments. Some branches use Android tablets at reception and others use iPhones, so she wants to see which face-to-face payment options are documented before her team commits to one.

She can find them in the SumUp plugin for Claude, whose bundled reference documentation covers five SumUp terminal solutions: Android Reader SDK, iOS Terminal SDK, Tap to Pay, Cloud API and Payment Switch. Terminal solutions are the in-person side of SumUp integrations, as opposed to online checkout. To start, she asks Claude for help with a SumUp integration. The plugin's marketplace listing offers two sample prompts on this side: "Integrate SumUp card payments into my Android POS app" and "Set up SumUp Cloud API to control a Solo card reader remotely".